**Adding a local directory under an official marketplace name**

A plugin catalog kept in a local directory can't be registered in Claude Code under a name reserved for official Anthropic marketplaces, such as `claude-community`. The attempt ends in `Failed to add marketplace:` plus a reserved-name sentence, and for any source other than GitHub or Git that sentence finishes `can only be used with GitHub sources from the 'anthropics' organization`. A repository outside `github.com/anthropics/` is turned away as well. The command enforcing this at registration time is `claude plugin marketplace add`.